**`validate_python`**

`validate_python` is the code grader function for Python output in the Claude Academy course "Claude with Google Cloud's Vertex AI". It uses Python's `ast` module to parse the model's stripped output into an abstract syntax tree. A successful `ast.parse` call returns a score of 10, and a `SyntaxError` returns 0.

```python
import ast

def validate_python(text):
    try:
        ast.parse(text.strip())
        return 10
    except SyntaxError:
        return 0
```